Reading every version of a skill from the Claude API can take several requests, since List Skill Versions (`GET /v1/skills/{skill_id}/versions`) returns results in pages. After each response, the client checks the `next_page` field. A `null` there means the list is exhausted. A string there is a token, and the client sends it in the next request as the optional `page` query parameter.